Managing a sandbox and deciding whether a session may run are separate jobs in the openshell-policy reference for Claude Managed Agents, found in `anthropics/claude-quickstarts`. The sandbox lifecycle and the token handoff belong to the quickstart script `../openshell/on-work.sh`. Refusals come from elsewhere: a session covered by a kill-switch stop is turned away, as is an agent that its profile (the settings for one kind of agent) does not admit. The profile comes from the operator's environment map, while the agent's id and version come from the session, read with that session's own token. These decisions are made by `dispatcher/hook.sh`, and a session has only one run at a time.